Ask Aya, the AI support tool of the National Domestic Workers Alliance (NDWA), was shaped by workers from the start, according to Co-founder and President Ai-jen Poo. NDWA ran a discovery process with a thousand workers to hone in on the problem it wanted to solve, and at first it was not sure the solution would be AI. Poo said workers helped shape the questions tested, picked the logo and name, and trained the AI from the beginning.